**Checking that MCP servers reached your self-hosted sessions**

The direct test for MCP servers in a Claude Code self-hosted environment, a public beta feature of Team and Enterprise plans, is to open a session there and have Claude list the MCP tools it has. If a server you added on the runner host or image is missing, read the runner's startup log. A warning there marks any captured entry that the runner discarded because it didn't recognize the entry's `type` value under `mcpServers`.